**Q: My Claude API project in C# built fine until I added a `using` for the beta types. Now I get CS0104 on `MessageCreateParams`. What did I break?**

You imported two namespaces that define the same name. In the Anthropic C# SDK (version 13.1.0), both `Anthropic.Models.Messages` and `Anthropic.Models.Beta.Messages` contain unprefixed types such as `MessageCreateParams`. With both in scope, the compiler cannot tell which one you mean and reports CS0104, the ambiguous reference error.

For a file that calls `client.Beta.Messages.*`, the safest fix is to remove the non-beta import and keep only this one:

```csharp
using Anthropic.Models.Beta.Messages;
```

`MessageCreateParams` then resolves to the beta type. If the file also needs non-beta types, alias that namespace with `using NonBeta = Anthropic.Models.Messages;` instead of importing it directly.